A print shop's office manager asks for a filter in her Claude event viewer called "not done by our staff". The developer's first draft hides every entry with an employee's email and assumes that the remainder is everything Anthropic did.

In the Compliance API Activity Feed, Anthropic's activity can take three forms. `anthropic_actor` means Anthropic acted on the organization, for example through internal tooling; its `email_address` is always `null`, because Anthropic operators are not represented by individual email. `system_actor` means automated background processing without a user or customer credential, and its nullable `service` field names the process when known.

The third form defeats the filter: processes that Anthropic runs on a user's behalf can appear as `user_actor` for that user. The viewer can match the first two `actor.type` values, but a `user_actor` entry does not prove that the signed-in claude.ai or Claude Console user acted.